**Four mistaken beliefs about fallback on Claude Platform, corrected**

A fallback sends a refused request (one that a Claude model declined) to a different model. These four assumptions about it don't hold.

*"Only the server or the SDK middleware can fall back."* Server-side fallback and client-side middleware are two of the options, and application code is a third. A developer's own code can notice the refusal and send the request on to another model.

*"A hand-written fallback ends once the second call goes out."* Anthropic's example "Retrying a refused request on another model" runs one step further. Detecting the refusal in your code comes first, sending the request to a second model comes next, and keeping the conversation on that model is the third step.

*"Choosing a fallback model takes no checking."* Anthropic maintains a reference for this choice, titled "Fallback models". It identifies the models that can take over a refused request, and it also states what to alter in the request when they do. A developer who picks a model from it still has the second question to answer.

*"A refusal category is just a label for logs."* The category is the value that classifies a refusal, and each value comes with documentation that a developer can act on. "Refusal categories" explains what the value covers, names the models that return it, and describes how to handle it. The list of models is useful when a team changes its primary model, because it shows which category values the new model returns.